**Optional headers of Delete a Memory Store**

`anthropic-version`, `anthropic-beta` and `anthropic-workspace-id` are the three headers listed for the Claude API's beta Delete a Memory Store endpoint, `DELETE /v1/memory_stores/{memory_store_id}`. All three are marked optional. `anthropic-version` takes a string, `anthropic-beta` takes an array of `AnthropicBeta` values, and `anthropic-workspace-id` takes a string. The endpoint itself deletes a store, its memories and its memory versions with no way to undo it.